Wanting a quick test, developer Rashid points the account of his self-hosted Agent Proxy for Claude Code at the AWS profile he uses himself, which signs in through IAM Identity Center. The proxy won't accept it.

The proxy refuses a profile that uses IAM Identity Center, `aws login`, or `credential_process`, and its account shouldn't be given a person's sign-in or a person's access keys at all. It needs an AWS identity when its secrets file has `aws-secretsmanager:` material or an `identity: aws_credentials` entry, and it finds one the way the AWS SDK does. Sources include EKS Pod Identity, an IAM role for its service account, an ECS task role, the EC2 instance profile, and `AWS_*` environment variables set for it. Rashid's proxy runs on an EC2 VM, so he uses the instance profile.